A pest-control company's field app answers technicians' questions about treatments. Its developer, Imani, wrote a loop that resends the same request whenever Claude refuses, and she wants something better as she moves to Claude Sonnet 5.6.

`/claude-api migrate`, from the `claude-api` Agent Skill bundled with Claude Code, performs fallback setup: it adds code that retries refused requests. The code uses one of three mechanisms, which are server-side fallback, the SDK middleware, or a fallback credit. Server-side fallback typically looks like this:

```text
fallbacks: "default"
```

The step applies to these target models:

- Claude Fable 5.2, Claude Fable 5.1 and Claude Fable 5
- Claude Opus 5.6, Claude Opus 5.5 and Claude Opus 5
- Claude Sonnet 5.6 and Claude Sonnet 5.5

Claude Sonnet 5.6 is on the list, so Imani's migration includes fallback setup.